One Claude-powered app returns a label from a fixed list, while another writes paragraphs that could be worded many correct ways. An eval of either must end with a score or a pass/fail for every input, but the two should not get there by the same route. The first has a constrained output space and the second an open-ended one. That distinction in output shape is what should drive the choice of grading method.